A hotel-booking team is taking its reservations Slack channel out of Terraform and wants Claude to work there exactly as before. The engineer has already protected the channel itself, but the configuration holds further resources tied to that channel, and she is about to delete them.

Those are `anthropic_beta_claude_tag_bundle_target` resources from Anthropic's Terraform provider. Each one attaches a Claude Tag Bundle, and destroying one detaches that Bundle. Claude Tag covers Claude's behavior in Slack, and its API is a beta for Claude Enterprise organizations only.

To keep the attachments, she replaces every such resource with its own `removed` block that sets `destroy = false`. For a resource named `reservations`:

```hcl
removed {
  from = anthropic_beta_claude_tag_bundle_target.reservations

  lifecycle {
    destroy = false
  }
}
```

With the channel's `removed` block and these in place, `terraform apply` ends Terraform's management and leaves the Bundles attached.